The business-pulse skill in Anthropic's small-business plugin pulls data from many connected tools into one brief, and it describes cross-connector synthesis, meaning linking items found in different tools, as the place "where this skill earns its keep." Its example is a Slack message that connects to a stalled HubSpot deal: Claude is told to surface that link in the #1 Priority section of the pulse. According to the skill, synthesis is why the pulse is more useful than checking each tool separately.